After two colleagues left and three contractors arrived, an operations lead named Tomasz no longer knows who can get into his company's advertising account, who can see which reports, or where sign-off authority ends. The account is in Google Display & Video 360 (DV360).

A skill for this job is included in Display & Video 360 Skills - Automations.app, a plugin in the Claude marketplace with 12 AI agent skills for DV360. It is named `dv360-account-access`. The plugin's listing says that the skill audits five things: DV360 account access, user roles, advertiser IDs, report permissions and approval boundaries. Tomasz's questions fall within that list: access and roles cover who gets in, report permissions cover who sees reports, and approval boundaries cover sign-off.

He obtains the skill by adding the plugin through the "Add to Claude" link on its marketplace listing.